Claude for Google Docs is the Google Docs part of Claude for Google Workspace, Anthropic's beta add-on for Docs, Sheets and Slides. It drafts text from scratch, and it tightens the wording and structure of a document. Changes are presented as a suggestion for review, and the user decides whether to apply that suggestion or dismiss it.